**Q: My scheduled Managed Agents deployment shows `paused`, and I'm sure only a person can pause one. Who did it?**

Possibly nobody. Check `paused_reason` on the deployment object in the beta Claude API. It is non-null exactly when `status` is `paused`, and null otherwise. A type of `manual` means a caller invoked the pause endpoint. A type of `error` means a scheduled fire, an automatic run from the cron schedule, recorded a failed run whose error auto-pauses the deployment. The nested `error` object names the cause:

```json
"paused_reason": {
  "type": "error",
  "error": {"type": "environment_archived_error"}
}
```

Here the deployment's environment was archived. Other causes include `agent_archived_error`, when the agent was archived, and `file_not_found_error`, when a referenced file resource no longer exists.